**`MAX_STRUCTURED_OUTPUT_RETRIES` in Claude Code**

`MAX_STRUCTURED_OUTPUT_RETRIES` sets the number of attempts Claude Code allows when the model's response fails validation against the schema given with `--json-schema` in non-interactive mode (the `-p` flag). Once that many attempts have failed without valid output, the run fails. The default is 5, which counts the first attempt plus four retries. A workflow subagent whose structured output fails validation is held to the same cap.

```bash
export MAX_STRUCTURED_OUTPUT_RETRIES=5
```